**Existing MCP servers cut off after allowing the sign-in server**

Allowing an OAuth authorization server in a Claude Enterprise MCP tunnel can remove access for other servers in two ways. With the Helm chart's egress policy on, all pods in the release's namespace are allowed until the first entry is added to the top-level `networkPolicy.egress.mcpServers`, where the authorization server must appear; list the others too if it was empty. Separately, the proxy's default RFC 1918 ranges give way to whatever you list. For an out-of-range address, enter its narrowest covering range and your other servers' ranges in `upstream.allowed_ips`.